Adding email to self-hosted Claude Managed Agents one line at a time, with a restart after each line, leaves the server unable to start partway through. The server needs to know the SMTP host, the sender and the recipients as soon as you set any `mail` value besides the password, even if that value is only `mail.port` or `mail.username`. Write all three required settings in the same edit: `mail.host`, `mail.from` and `mail.recipients`.